**Q: We're moving Claude Code telemetry to a new collector. I put the new URL in `OTEL_EXPORTER_OTLP_ENDPOINT` in managed settings, which should beat everything, but terminal sessions still hit the old one. Why?**

Check the Enterprise Admin Console. If an administrator has set **OTLP endpoint** under **Telemetry & updates** there, the Claude Code terminal sessions that export to it don't follow your endpoint, protocol or gRPC certificate variables. Those sessions keep exporting to the console's collector when `OTEL_EXPORTER_OTLP_ENDPOINT` is set, even when it is set in managed settings. To send their OpenTelemetry data somewhere else, change the **OTLP endpoint** field in the console itself.